**Q: We care most about goals, feedback and 1:1s, and less about formal reviews. Does the Lattice plugin for Claude have anything for those, or for competencies?**

It lists one tool for each of those four topics. On the Lattice plugin's Claude marketplace page, feedback has `find-feedback`, goals have `list-goals-for-employees`, and one-on-ones have `find-one-on-ones`. For competencies the tool is `list-grow-competencies-for-employees`, whose name refers to grow competencies. Two of these names begin with `find-` and two with `list-`, and both `list-` tools end in the plural `for-employees`. They are the final four of the plugin's 20 listed tools, following the groups for people and organization, reviews and updates.